**Turning a Java launch command into a Claude for Desktop MCP entry**

Claude for Desktop starts the Spring AI Java weather server (Model Context Protocol version 2025-11-25) with this command:

```bash
java -Dspring.ai.mcp.server.stdio=true -jar /ABSOLUTE/PATH/TO/PARENT/FOLDER/mcp-weather-stdio-server-0.0.1-SNAPSHOT.jar
```

In `claude_desktop_config.json` that line is split up: `java` goes in `command`, and the three remaining pieces go in the `args` array, with the path kept absolute. The macOS/Linux result sits under `mcpServers`, keyed by the server name `spring-ai-mcp-weather`:

```json
{"mcpServers": {"spring-ai-mcp-weather": {"command": "java", "args": ["-Dspring.ai.mcp.server.stdio=true", "-jar", "/ABSOLUTE/PATH/TO/PARENT/FOLDER/mcp-weather-stdio-server-0.0.1-SNAPSHOT.jar"]}}}
```